Before writing any code, Hannah wants her idea for a small command-line tool examined from several viewpoints, including a hostile one. Claude Code's agent teams handle this: a lead session spawns independent teammates. The feature is experimental, so she first sets `CLAUDE_CODE_EXPERIMENTAL_AGENT_TEAMS=1`. Then, in an interactive session, she describes the task and the teammates in natural language:

```text
I'm designing a CLI tool that helps developers track TODO comments across
their codebase. Spawn three teammates to explore this from different angles:
one on UX, one on technical architecture, one playing devil's advocate.
```

The prompt works well because the three roles are independent and need not wait on each other. Claude populates a shared task list (in a session that has the Task tools), spawns a teammate for each perspective, has them explore the problem, and synthesizes their findings when they finish.